**Q: We're running a self-hosted sandbox with the Claude API beta. I figure we have to write our own loop for polling, acking and heartbeats. Is that on us?**

No. The pre-built environment worker provided in the SDKs and CLI calls those endpoints automatically to orchestrate sessions with self-hosted sandbox environments. The three endpoints are Poll for Work, Acknowledge Work and Record Heartbeat:

```
GET  /v1/environments/{environment_id}/work/poll
POST /v1/environments/{environment_id}/work/{work_id}/ack
POST /v1/environments/{environment_id}/work/{work_id}/heartbeat
```

The Claude API beta reference attaches the same note to each of them: "They are included here as a reference; you do not need to invoke them directly."